**Which server-side limits on event streams should I know before writing a client for self-hosted Claude Managed Agents?**

Two settings matter: one for how many streams can be open, and one for how long they can stay quiet.

`limits.max_streams_per_session` (`CMA_LIMITS__MAX_STREAMS_PER_SESSION`) is the most event streams that clients can hold open on each server for one session and its threads. The default is `64`, and `0` removes the limit. Opening another stream at the limit returns a `429` error.

`limits.event_stream_idle_timeout` (`CMA_LIMITS__EVENT_STREAM_IDLE_TIMEOUT`) is how long a client's stream can go without an event before the server closes it. The default is `10m`. Zero isn't allowed here, because the value must be greater than zero.